Sales and purchases reported by Amazon Ads can be checked against one another by ad product, by total and by attribution definition (the definition used to credit a result to an ad). Reconciling the reported figures across those three dimensions is the stated task of a skill in the Claude marketplace plugin Amazon Ads Optimizer – Automations.app. Its identifier is `amazon-ads-attribution-qa`.